RelayOrb is a plugin listed in the Claude marketplace on claude.com. According to its listing, the plugin does three things. It generates configurations for the RelayOrb gateway, it checks request reservations against the budgets set for apps, and it sets up local recording of MCP traffic. The listing offers an "Add to Claude" link for installing it.